**Claude's Microsoft 365 connector serves many companies from one server. What stops another company's users from reaching our data?**

Isolation rests on the tokens. The connector's server uses the common tenant configuration, so it accepts tokens from any Microsoft Entra ID tenant. Each user's token carries their organization's tenant ID in the `tid` claim, and that value is validated. The Graph API tokens that the connector obtains through the On-Behalf-Of (OBO) exchange are automatically scoped to that user and their tenant. Finally, the design of Microsoft Graph's OAuth 2.0 implementation cryptographically prevents cross-tenant token access.